**Why the scheduled reviewer has a minimum SDK version**

Three tools must be in place before running the Claude Cookbook scheduled repository reviewer: an Anthropic API key, Python at version 3.11 or newer, and a recent enough Claude Agent SDK. The SDK floor exists because of failure handling. The reviewer catches a specific typed error when a run fails, and that type entered the package in release 0.2.140. The dependency is therefore written as `claude-agent-sdk>=0.2.140`, and the error class behind the requirement is `ResultError`.